**Connecting to an MCP server on the same machine**

When an MCP server runs as a local process on the same computer as its client, the two can exchange messages directly through standard input/output streams. That path avoids network overhead and offers optimal performance. In the Model Context Protocol (MCP), this mechanism is named the stdio transport. MCP offers two transports in total: stdio for local process communication and Streamable HTTP, which enables communication with remote servers.